**Giving a Remote Control session its own title**

A custom session title that shows up in claude.ai/code can be set when using Remote Control in Claude Code. Typing `/remote-control My Project` uses "My Project" as that title, and passing `--name "My Project"` to `claude remote-control` does the same. Supplying a name is optional. This argument to `/remote-control` and `claude remote-control` first appeared in Claude Code 2.1.69.